**A `403` caused by the caller's IP address**

A request can be refused with `403` because of where it originates. This happens when the organization's IP allowlist is enforced, the list contains a range, and the sending address falls outside the list. An administrator calling from such an address cannot add it to the list in that same call. The rule applies to Replace IP Allowlist, the beta Claude API method reached at `POST /v1/organizations/ip_allowlist`.